Aisha, an operations lead at a game studio, scanned the channel list in her Claude admin settings, saw no **legacy Claude in Slack** labels anywhere, and was about to tell her manager that the switch was finished. A clean list doesn't prove that, because one row can't show the label.

In the Claude Tag admin settings, the **Slack** row under **Claude's access > Channels** never displays the **legacy Claude in Slack** marker, even when it is on the old version. Aisha has to check it directly: open **Claude's access > Channels > Slack** (`https://claude.ai/admin-settings/claude-tag/channels/slack`), go to the **Advanced** tab, and look at **Claude Tag version**. If it reads **Legacy (disabled)**, she sets it to **New**. Only after that check, and after fixing any marked workspaces or channels, has she covered every row.